Content that has to be stored on Anthropic-operated infrastructure cannot be used from Claude Code once an organization on Claude for Enterprise has Zero Data Retention (ZDR) turned on. That storage requirement is why a member of such an organization who wants to work with Claude Docs or Claude Sheets in Claude Code cannot: both count as artifacts, and artifacts in Claude Code are disabled under ZDR.